**Q: Where do Claude Security scheduled scan results show up, and what's in them?**

A scheduled scan in GitHub Actions puts its report in the job summary, and that report has no suggested fixes. When a finding is a hard-coded credential, the summary shrinks to each finding's place, severity and CWE. The scan may not cover every folder: it can set aside those with no product code, such as tests, and the report's Coverage section names them. If you want the findings tracked as alerts, the Claude Security plugin's CI guide says to add code scanning.